**Q: What guard should a client have before it starts work on a subagent's tool call?**

Check whether the call already has a result, and skip it if it does. In Claude Managed Agents (beta) with async tools, when the server closes a subagent's call or you deny it, a copy of the error result also appears on the primary thread's stream. That copy can arrive ahead of the event for the call itself, so a client may see the ending before the request. Keeping track of which calls have results lets you avoid starting one that is already closed. The copy isn't guaranteed, though: if the subagent's thread is archived, its call might get no copy on the primary stream.